# Built-in and custom RBAC Roles compared

The `anthropic_rbac_roles` data source in the Anthropic Terraform provider returns a list of RBAC (role-based access control) Roles. Each role in that list has a `source` attribute that reports whether it is built-in or custom, through the nested attributes `built_in` and `custom`. The provider's documentation describes the two kinds as follows.

| | Built-in role | Custom role |
|---|---|---|
| Nested attribute of `source` | `built_in` | `custom` |
| Can the organization's administrators change it? | No | Yes |
| Can the organization's administrators delete it? | No | Yes |

**Control.** Anthropic provisions a built-in role, and the organization's administrators can neither modify nor remove it. A custom role is open to both actions by those administrators.

**Naming.** For either kind, `display_name` is the role's name. With a built-in role, the value is Anthropic's name for the access that the role grants. The fact that administrators cannot change a built-in role does not make this name permanent, because Anthropic itself may change it. A reference meant to last should hold the role's `id` in place of its name.

**Limits of the comparison.** The two columns above may not always cover every role. The documentation warns that more values of `type` may be added, which means that "not `built_in`" and "`custom`" are different tests. A configuration that wants the roles its administrators can change or delete should look for `custom` itself instead of collecting whatever remains after the built-in roles are excluded.